The minimum purchase for Claude API credits is $5 USD. It applies to credits bought on the Billing page of the Claude Console (`platform.claude.com/spending/billing`). Buying credits is one way to begin using the Claude API, which has no free tier and gives new accounts no free credits. Subscribers to a Claude Max, Ultra, or Team plan can instead claim the monthly API credits their plan includes.